Terraform changing, destroying, or creating resources after an upgrade, with no error shown, can come from comparing an object with a string. A related mistake is more visible: assigning a string where an object is expected halts `terraform plan`. Both trace back to the Anthropic Terraform provider release noted on December 15, 2026, which turned some arguments and attributes into objects.